Context editing carries beta status on every Claude model. The feature, which clears specific content such as old tool results or earlier thinking blocks from conversation history, is reached through the Messages API, and there it is available for all models. Supported model IDs include `claude-opus-5-6`, `claude-sonnet-5-6`, `claude-haiku-5-5` and `claude-fable-5-2`. Using it requires the beta header `context-management-2025-06-27`.